**`CLAUDE_BYTE_STREAM_IDLE_TIMEOUT_MS` in Claude Code**

`CLAUDE_BYTE_STREAM_IDLE_TIMEOUT_MS` sets the timeout of Claude Code's byte-level watchdog, the timer that aborts a streaming response when no bytes, including SSE keep-alive pings, arrive on the wire. The event-level watchdog, which aborts when no response events parse, keeps its own timeout. Claude Code clamps the value to a range of 10 seconds to 30 minutes. If `CLAUDE_STREAM_IDLE_TIMEOUT_MS` is also set, this byte-specific variable takes precedence for the byte-level watchdog.

```bash
# 60 seconds
export CLAUDE_BYTE_STREAM_IDLE_TIMEOUT_MS=60000
```